# Decision Guide: A Problem Found in the MCP Specification After Hard Freeze

SEP-3398, the Model Context Protocol (MCP) process proposal accepted 2026-10-14, starts hard freeze 1 month ahead of a specification release. After that point nothing in the frozen specification changes without approval from a full Core Maintainer vote. These questions decide what happens to a proposed change.

**What kind of change is it?**

| Proposed change | Eligible for a vote? |
| - | - |
| Fix for a critical security vulnerability | Yes |
| Fix for a release-blocking correctness defect | Yes |
| Fix for a release-blocking interoperability defect | Yes |
| Feature addition | No, and it must not be submitted |
| Discretionary redesign | No, and it must not be submitted |

**Does an eligible fix need its own SEP?** No. The primary release manager, one of the two people who coordinate the cycle, handles it as an ordinary pull request. They document the defect, why it cannot wait, the smallest correction, and the effect on SDKs and release artifacts, then open a recorded vote to the whole Core Maintainer group. A SEP sponsor and a meeting presentation are also unnecessary.

**Is there too little time for a seven-day vote?** The primary may shorten it after informing all eligible Core Maintainers of the new deadline and the reason. Emergency votes are not confined to the Core Maintainer review window. Passing still takes yes votes from more than half of everyone eligible.

**What if no safe fix is possible before release?** The affected new feature and its dependent changes can be removed, but removal is held to the same standard: a qualifying emergency and approval through the same full vote. The rest of the specification ships on schedule.